**Q: We're about to enable automatic deletion of inactive Claude Tag sessions. What will people in Slack notice afterward?**

Nobody is notified when the **Retention period for Claude Tag sessions** setting (Enterprise plan) deletes a session, but several effects can show up:

- An old thread may need a mention before Claude responds again, and so may a channel with **Respond automatically** on.
- Members may need to allow their personal connectors in a channel again.
- A paused routine, meaning a scheduled or run-once task, may need to be set up again if it ran in a deleted session.
- Work that a session hasn't pushed from a self-hosted runner can be lost.

If your sessions run in a self-hosted environment, a `post-session` hook can save unpushed work.